**Telling Claude Code failures apart**

Knowing whether a request hit a server rate limit or a plan usage limit became easier in April 2026, when Claude Code started treating the two separately in its messages. A link to status.claude.com was attached to 5xx/529 errors, and a slash command that Claude Code didn't recognize was answered with its nearest match. All three changes arrived on April 14, 2026, in version 2.1.108.